# Troubleshooting: A Claude Cowork Feature Is Missing for a Member

This entry covers Team and Enterprise organizations where **Chat** and **Cowork** appear as separate options.

## "Cloud sessions are on, but I don't have them" (Enterprise)

Look at the member's role. Once an Enterprise owner turns on **Cowork in the cloud**, the switch for remotely run sessions, members with the User, Admin, Owner, or Primary Owner role all have it. Someone whose role is set to **Custom** is treated differently and needs at least one custom role that includes the Cowork in the cloud capability.

## "Automatically approve isn't in my mode selector"

**Automatically approve** is the mode in which Claude carries on without pausing to ask about each step. It disappears from the selector when **Allow "Automatically approve" mode** is off in **Organization settings > Capabilities**. That setting is on by default; organizations that have enabled HIPAA should check *Unified Claude Coverage for HIPAA customers*. While the mode is allowed, members can switch modes within any session.

## "Claude can't open sites in my Chrome"

Two things must be in place. The owner enables the feature under **Browser access** in **Organization settings > Capabilities**, or under **Claude in Chrome** in the settings menu when Browser access isn't displayed. The member also has to have the Claude in Chrome extension installed.

## "Computer use doesn't work in my task"

Check how the task was started. Computer use doesn't function in tasks started with the **Cowork** option, so this is expected behavior. The article *Set up computer use for Team and Enterprise plans* lists what the feature needs.